**Decision guide: what color does a cell get in a data pack?**

The datapack-builder skill in Anthropic's Investment Banking plugin has Claude build Excel data packs (standardized financial workbooks) with the xlsx skill, which it requires for all Excel file creation and manipulation. Color follows a two-layer scheme, and two questions settle any cell.

**Question 1: What does the cell contain?** The answer sets the font color. These colors come from the xlsx skill and are mandatory.

- A hardcoded input, such as historical data or an assumption, gets blue text (RGB 0,0,255). Normal text is not made blue.
- A formula or calculation gets black text (RGB 0,0,0).
- A link to another sheet gets green text (RGB 0,128,0).

**Question 2: Are fill colors wanted?** Fill is optional, and the default is white or no fill. If the user requests colors or professional formatting, the standard scheme applies:

- Section headers have a dark blue background (RGB 68,114,196) with white text.
- Sub-headers and column headers have a light blue background (RGB 217,225,242) with black text.
- Input cells have a light green/cream background (RGB 226,239,218) with blue text.
- Calculated cells have a white background with black text.

Users who specify custom brand colors can override this fill scheme.

When both layers are in use, blue text on light green fill reads as "User-entered data", black text on white reads as "Calculated value", and green text on white reads as "Reference from another tab". The skill's own summary is: "Font color tells you WHAT it is. Fill color tells you WHERE it is (if used)."